# Five mistaken beliefs about Security posture attestations

The Security posture page in claude.ai rates an organization's Claude settings against controls that Anthropic recommends. People can add attestations to those controls, and the Compliance API reports on them. These misreadings are easy to make.

**"An attestation is the outcome of a scan."** It is a human statement, recorded by someone describing how the organization stands on a control. Checks are separate and run automatically on automatic controls.

**"Only controls that Anthropic cannot check can be attested."** Most controls can carry an attestation. That includes automatic controls, regardless of what their check found.

**"Passed means implemented."** Accepted risk (`accepted_risk`) declares that the control is not in place and that the organization accepts this. While it is in effect on an automatic or manual control, the result is still `passed`. A green row can therefore hide a missing control.

**"Attesting Completed overrides a failing check everywhere."** In the response from the Compliance API endpoint for current results, an automatic control attested as `completed` whose check fails has the result `failed`. This creates a contrast worth remembering: on a failing automatic control, an accepted risk in effect counts as `passed`, while a Completed attestation comes back as `failed`.

**"Attestations last forever, and a script can renew them."** Saving an attestation gives it an end date 90 days later, and only a deliberate choice to save without an end date avoids that. Renewal cannot be scripted through the Compliance API, which reads attestations but has no way to make them. Someone who can attest has to do it on the page.